A deleted project document's name is the detail that its upload record in the Claude Compliance API will not give you. Three other details are available there: which project the document went into, when it was uploaded, and by whom. If that metadata is all you need about a document that no longer exists, look up its `claude_project_document_uploaded` activity record.